Every release day, Mei opens her team's deploy checklist and feeds it to Claude Code one step at a time, along with a couple of supporting files. She would like the whole procedure to be something Claude can simply pick up.

In Claude Code that package is a skill: a set of instructions and helper files that teaches Claude a specific workflow. Following a deploy runbook is one typical use; generating a PDF report and scaffolding a component are others.

A skill reaches Claude in two ways. Mei can invoke it with `/`, just as she would a built-in command, and skills can also load automatically when they are relevant. To check whether a teammate has already built one for deploys, she runs `/skills`, which lists the skills available in the session.